**Q: I've worked with TRES Finance data for a while and want to know exactly what the recon gaps skill gets back for each gap. Does it see pending transactions too?**

It does. The TRES Finance `reconciliation` query used by the tres-recon-gaps skill (TRES Finance plugin for Claude Code) returns an overall `totalCount` plus a list of results, and each result includes both a count and a total amount of pending transactions. The selection looks like this:

```graphql
totalCount
results {
  id
  amount
  calculatedBalance
  state
  status
  gap
  belongsTo { id name identifier }
  asset { key identifier symbol platform }
  pendingTransactionsCount
  pendingTransactionsTotalAmount
}
```

So every row also identifies what it belongs to (id, name, identifier) and which asset it concerns (key, identifier, symbol, platform).